Pre-reading every step's instruction file wastes context and memory, so each one, called a subskill file, is to be opened only at the moment its step is ready to execute. Step 1 shows the pattern: `references/01-research-protocols.md` stays unread until that step needs to run. Parallel execution is ruled out as well, and Steps 2, 3 and 4, which develop the protocol, go in that order. These instructions to Claude are the lazy loading rule of the clinical-trial-protocol-skill in the anthropics/life-sciences repository.